**`~/.claude/feedback-bundles/` in Claude Code**

`~/.claude/feedback-bundles/` is the directory where Claude Code's `/feedback` command stores a report as a local archive when it has no Anthropic credential to send it with. That is the case in a session that sets `ANTHROPIC_BASE_URL` to an LLM gateway and uses a gateway credential: behind a gateway, neither `ANTHROPIC_AUTH_TOKEN` nor a key outside the Anthropic API key format counts as an Anthropic credential. The report is not sent automatically. Deliver the file yourself, either to your Anthropic account representative or as an attachment to a support request.